**Q: Low-risk device studies can go ahead with IRB approval alone. A low-risk drug study gets the same shortcut in the clinical-trial-protocol skill, doesn't it?**

It doesn't. The skill in Anthropic's anthropics/healthcare repository calls this a key difference from devices. On the device side, a non-significant-risk (NSR) study needs only IRB approval, not FDA approval of an IDE (Investigational Device Exemption). For drugs and biologics, the skill states that an IND (Investigational New Drug application) is required for all investigational products, with no equivalent of the NSR exemption. The IND must be submitted before Phase 1 clinical trials begin, and a 30-day FDA review period comes before the study starts.